Kenji, a QA engineer, has Claude Code read a dozen pages from one vendor site in quick succession. He counts outbound calls and sees a single lookup to `api.anthropic.com` for that site, while another hostname that keeps failing triggers a new lookup on every attempt. He suspects a bug.

This is how caching works for the WebFetch domain safety check, the step in which Claude Code's WebFetch tool sends a hostname to Anthropic for comparison with a safety blocklist before fetching a URL. A hostname that passes is cached for five minutes, so further fetches from that host within the window can use the cached result. A hostname that was blocked, or whose check failed, is re-checked on the next request. If a check failed because of a brief network problem, Kenji does not need to wait five minutes, because the next WebFetch request for that hostname runs the check again.